Two partners who share an office disagree about tool suggestions. One handles tax matters but likes seeing anything relevant regardless of field. The other wants no suggestions at all.

Each can get that result through the new skill notifications setting, which controls the related-skills-surfacer skill. That skill is part of the legal-builder-hub plugin in Anthropic's claude-for-legal repository and suggests community-built legal skills. The setting lives in the hub's configuration file:

```
~/.claude/plugins/config/claude-for-legal/legal-builder-hub/CLAUDE.md
```

It has three values. "All" surfaces any match. "Matching practice profile" filters suggestions by the user's practice profile and is the default. "None" turns the skill off. The curious partner would choose "All", and her colleague would choose "None". Someone who leaves the default in place gets suggestions filtered to their practice profile.